# What validation messages predict about loading a Claude Code plugin

`claude plugin validate` checks a Claude Code plugin's manifest and component files. Several of its messages correspond to a specific outcome when a session loads the plugin, and knowing the outcome helps in deciding what to fix first.

One message predicts a failure. `Path not found: <path>. The runtime loader will report this as a load failure.` appears when the manifest names a component path that doesn't exist, and the remedy is to correct the path or create the directory. A related message, `Path contains ".." which could be a path traversal attempt: <path>`, flags a component path that escapes the plugin directory; only paths inside the plugin root belong there.

A second outcome is partial loading. `Invalid JSON syntax: <parse error>` is printed for a malformed manifest or a malformed `hooks/hooks.json`. While the hooks file stays invalid, sessions load the plugin and leave out that file's hooks.

Some values are simply ignored. A manifest field outside the schema produces `Unknown field '<key>'`, and Claude Code skips it at load time; remove it or adopt the suggested name. A `claude-code` value under `engines` that isn't a semver range such as `">=2.1.0"` produces `Must be a version range such as ">=2.1.0"; got "<value>". It will be ignored at load time.`

Frontmatter, the YAML block between `---` delimiters in a skill, agent, or command file, is checked when a plugin directory is validated. A missing or invalid block yields `No frontmatter block found` or `YAML frontmatter failed to parse: <error>`; add or repair it.

`No frontmatter block found` and `Unknown field '<key>'` are both warnings. They fail validation only when `--strict` is passed.